A researcher might need to find papers on PubMed, check preprint servers, open journal articles, look through drug target databases and browse registries of clinical trials. In Claude, a single plugin covers every one of those steps, so the literature search, target lookup and trial browsing happen through the same tool. Its name in the Claude marketplace is Bio Research.